Rosalind, a junior developer at a travel startup, looks up a bearer credential in a vault and notices that the authentication details contain no token. She suspects that the token was never saved and starts drafting a bug report.

A missing token in the reply is expected. The Claude API never returns sensitive credential fields in responses. In the example response of the beta Retrieve a Credential endpoint, `GET /v1/vaults/{vault_id}/credentials/{credential_id}`, the `auth` object holds just two fields:

```json
"auth": {
  "mcp_server_url": "https://example-server.modelcontextprotocol.io/sse",
  "type": "static_bearer"
}
```

The `type` is `"static_bearer"`, and `mcp_server_url` gives the address of an MCP server. No token value appears beside them. Rosalind can use this call to check the authentication type and server address of her credential, but she cannot use it to view the token.